# Change review: a Claude for Government configuration request

An administrator submitted three changes affecting Claude Desktop. The reviewer's comments follow each one.

**Proposed: set `desktopHome` in the device management profile so that members see only Code.**

Change requested. The home is changed with the **Claude Desktop home** setting on the admin portal's **Config** page, not with `desktopHome` in a profile. The option for Code only is **Off**. The others are **Standard** (Chat and Cowork combined), **Simple** (Chat), **Chat only** (Chat without Advanced file analysis), and **Separate settings**, which defers to the Chat, file analysis, and Cowork switches. An agency choice other than **Separate settings** overrides those switches unless a level above has locked one. The setting's default comes from Anthropic, and it needs Claude Desktop 1.52386.0 or later. Simply turning off Chat is not a dependable substitute: from November 10, 2026, members whose settings give them Cowork get **Standard** in Claude Desktop 4.29.0 or later, where turning off Chat or Advanced file analysis has no effect.

**Proposed: turn off Claude Desktop to remove a departing member's access.**

Rejected. The **Claude Desktop**, **Claude Code**, and **Claude for Microsoft 365** switches disable applications rather than accounts, and they are not a security boundary. Deactivate the member's account, which cuts them off from everything at once.

**Proposed: turn on Export and import between computers for a laptop replacement, described as an "encrypted backup".**

Approved with a wording fix. The setting is off by default and requires Claude Desktop 6.6395.0 or later. Members export their Claude Desktop data to a zip file and import it on the other computer, but the file isn't encrypted.